**Q: We turned on `parentSettingsBehavior: "merge"` so Claude Desktop could pass policy to its Claude Code sessions. That only opens the door for Claude Desktop, right?**

No, the opt-in isn't tied to one app. Parent settings are the settings that an application passes when it starts Claude Code. After an administrator deploys `parentSettingsBehavior: "merge"` in Claude Code managed settings, every host process that launches Claude Code is able to supply them. Claude Desktop is one such host, but an application built on the Agent SDK or an IDE extension qualifies too. To keep what those hosts pass as close to restriction-only as Claude Code's filter supports, deploy the five `allowManaged*Only` locks and their allowlists alongside the opt-in.